**Kit modes in `uplifting-biomolecular-modeling`**

Each kit in Anthropic's `uplifting-biomolecular-modeling` release of accelerated builds runs its tool in a named mode. `off` is the unmodified tool. `exact` gives the same outputs, faster. `fast` is faster still, with small documented numeric differences. `big` uses the least GPU memory, for inputs the other modes cannot hold. Not every kit has all four, and most kits run `fast` when no mode is named. The Binder Gauntlet guide says to use the same mode for controls and candidates and to record it in `TOOLS.md`, its tool-description file.